**`rate_limit_error` (429) in the Claude API**

`rate_limit_error` arrives with HTTP 429 and has several possible causes. Your organization may have hit a rate limit, reached the monthly spend cap of its usage tier, or reached a spend limit on the Claude Code workspace. A 429 is possible even below your rate limits: a sharp increase in usage can cause one, a behavior known as ramp limits.